**My C# console app should log Claude's reasoning above its final reply. Do I need to sort the response pieces first?**

Sorting isn't necessary. In a response read through the Anthropic C# SDK, any `ThinkingBlock` entries come before the `TextBlock` in `response.Content`, so one pass in order gives reasoning first and the answer after. The `TryPick*` methods narrow each content block to its concrete type:

```csharp
foreach (var block in response.Content)
{
    if (block.TryPickThinking(out ThinkingBlock? t))
    {
        Console.WriteLine($"[thinking] {t.Thinking}");
    }
    else if (block.TryPickText(out TextBlock? text))
    {
        Console.WriteLine(text.Text);
    }
}
```

Here `response` comes from `client.Messages.Create`. On Fable 5/5.1/5.2, Mythos 5/5.1/5.2, Opus 4.7+ and Sonnet 5+, `t.Thinking` is empty by default, so request `new ThinkingConfigAdaptive { Display = Display.Summarized }` to get thinking text.